While tidying DNS records, a game studio points the hostname of its bug-triage service at an address on the office network. Everything loads fine from employees' desks. The service's updates from Claude Managed Agents sessions end at once.

Anthropic delivers Managed Agents webhooks only to HTTPS URLs on port 443 with a publicly resolvable hostname. If the URL resolves to a non-public IP at connect time, the endpoint is disabled immediately. Its `disabled_reason` is set to:

```
auto-disabled: endpoint URL resolved to an invalid address
```

Since the check happens at connect time, a hostname that worked at registration can trip it after a later DNS change. The studio should make the name resolve to a public IP again and re-enable the endpoint from the Console under Manage -> Webhooks. Events emitted while it was disabled are not replayed, so the service should fetch its sessions to catch up.